**Setting up a vaulted API key for Claude Managed Agents. What's the tightest configuration, and is there anything to check before I apply it?**

For each environment variable credential, use two settings. Set the credential's `networking` to `limited` with the exact hosts the key is meant for, and set `injection_location` to headers only:

```json
{"header": true, "body": false}
```

The field is `injectionLocation` in the Java and PHP SDKs and `InjectionLocation` in C# and Go. Check first that the service reads its key from a request header. One that looks for the key in the body will receive the placeholder that sandbox code holds, not the real secret, and will reject the request. Managed Agents is in beta, and these credentials aren't offered with self-hosted sandboxes.